`build-zoom-phone-integration`, the Zoom Phone skill in the partner-built Zoom plugin of Anthropic's knowledge-work-plugins repository, ends its list of high-level scenarios with a migration case and an administration case. The migration moves call analytics from legacy call logs to call history/call elements. The administration case automates call-handling settings for users, auto-receptionists and call queues.